`CLAUDE_CODE_DISABLE_NONESSENTIAL_TRAFFIC` took on an extra effect in Claude Code 2.1.290: it now also skips the startup connection warm-up. A second network-related change in that version concerns MCP startup behind a network proxy. When the proxy blocks an MCP server, answering with HTTP 403, Claude Code no longer retries that server three times.